Freshly created user profiles reach Claude Models on Google Cloud (Google managed) after a delay that can be a minute or more. A user profile is the record whose ID attributes requests to an end customer, and for this platform it is created in an organization on the Claude API or on Claude Platform on AWS. Because of the delay, create the profile when the end customer signs up. Creating it right before their first request is too late to count on.